**Q: Does Claude Tag only act when somebody pings it?**

No. Anthropic's Claude Tag guide for startups distinguishes two kinds of work for Claude in Slack. Many use cases are reactive: something happens, and Claude responds. Routine reporting is different, because Claude owns the work on a schedule, much as a teammate owns a recurring deliverable. The Claude Tag feature for this is called Routines. You describe the outcome you want once, and Claude runs it every time and posts the result where the team already works. The guide's example is a teammate asking for a Monday pipeline update and Claude posting a weekly digest with a chart.